**Odd one: I interrupted a session after unpausing, and seconds later the agent was calling tools again. What went wrong? Self-hosted Claude Managed Agents.**

Nothing went wrong. A `user.interrupt` event closes the open tool calls, but the agent can then answer an earlier message and call tools while doing so. That is why you interrupt repeatedly, reading the status and newest events each time.

Stop when either condition holds:

- The session is `idle`, and no `session.thread_status_running` event is newer than your last interrupt.
- The session is `idle`, and the `stop_reason.type` of its newest `session.status_idle` event is `budget_reached`.

A session in the second group can still continue its turn if someone raises or removes its budget.